# Decision Guide: When Does `tres-export-3rd-party-contacts` Apply?

`tres-export-3rd-party-contacts` is a skill in the TRES Finance plugin for Claude Code. It pulls every third-party (non-owned) address out of a TRES Finance environment and delivers them in an XLSX workbook for building a contacts list. Under the skill's workflow, Claude handles extracting, deduplicating and enriching the addresses, and the user's remaining task is to label them.

**Use the skill when the request is to:**

- export, list or identify third-party addresses, counterparties or external addresses found in transactions, even if the word "contacts" never comes up;
- prepare a file for importing contacts;
- find unknown addresses;
- build an address book from transaction history.

**Do not use the skill when the request is to:**

- view contacts that already exist;
- search the address book.

**The deciding question** is whether the user wants new third-party addresses extracted from transaction data. That is the only purpose the skill is meant to trigger for.

The data behind the skill has the same boundary. It runs the TRES GraphQL query `accountTxsSummary` with `identificationState: "UNIDENTIFIED"`, which is the query behind the "Unidentified Addresses" tab under Accounts in the TRES UI. That query leaves out the organization's own wallets and returns only external counterparty addresses that have no name yet. A counterparty that has already been named is not among the results.

Two sample requests show the split. "List the counterparties in our transactions that we haven't named" fits the skill. "Show me the contacts we have saved" does not.